**Once Claude has mapped a legacy system, does the firm have to rebuild it from scratch?**

No. Rebuilding is one of three paths in Anthropic's guide "The AI investment firm." After Claude maps the legacy system and extracts the business rules buried in its code, the firm can upgrade the system in place, port it module by module, or rebuild it on a modern architecture. One step is shared by all three: the firm runs the old and new versions side by side to confirm that their outputs match. A firm that only upgrades in place still does this comparison, just as one doing a full rebuild would.